Two dispatchers at a taxi cooperative open the shift-planning agent at the same moment, and both jobs use one shared set of driver notes on one machine. The second job fails, and the log says `something already exists at the memory store's path`.

On a Claude Managed Agents (beta) self-hosted worker, which mounts each memory store as a directory on the host, that line has two possible causes:

- A different session on the same filesystem is using the path right now.
- An earlier session's worker was killed before its teardown ran, and the directory was left behind.

The cooperative's case fits the first cause: a live session holds the directory, so it must not be removed. To let both dispatchers work simultaneously, the developer has to isolate the sessions that share the store. In the second case, the leftover directory is removed instead, and its unsynced edits are lost.